**We can't even save comments, so how can an attestation "have a comment"?**

*Full text: "This control's attestation has a comment that this page no longer shows for your organization".*

The comment predates the restriction. Data-handling settings prevent some organizations from saving comments on the Security posture page in claude.ai. A comment that someone saved before those settings applied is not removed: it stays stored with its attestation, and the page hides it. Because a save might delete that hidden comment, the page refuses it and shows this message after you click **Attest**.

The message itself asks you to contact your Anthropic account team before you clear the attestation. Do that first, since clearing would delete the hidden comment for good.